A Claude Code agent can be connected to Slack as the dedicated agent of a channel or workspace, and it can also be allowed to read or write in a further channel beyond the one it is assigned to. The Compliance API's GET `/v1/compliance/activities` endpoint reports these separately. Granting and revoking the further channel show up as `ccr_agent_slack_access_scope_created` and `ccr_agent_slack_access_scope_deleted`. Making and removing the dedicated assignment, called a binding, show up as `ccr_agent_slack_binding_created` and `ccr_agent_slack_binding_deleted`.